Hannah leads developer tooling at a game studio. Her team pushed new plugins to GitHub, but colleagues do not see them in the company's internal catalog, and she wonders whether an admin changed something.

Admin actions on organization plugin marketplaces are logged in the Claude Compliance API's activity feed:

- `marketplace_created`, `marketplace_updated` and `marketplace_deleted` cover the marketplace itself.
- `marketplace_manager_role_assigned` and `marketplace_manager_role_unassigned` record an admin allowing an RBAC custom role to manage a marketplace, or stopping it from doing so.
- `marketplace_webhook_provisioned` and `marketplace_webhook_deleted` record an admin provisioning or removing the marketplace's GitHub push webhook.

Since her question concerns GitHub pushes, Hannah starts with the webhook types and marketplace updates:

```http
GET /v1/compliance/activities?activity_types[]=marketplace_webhook_deleted&activity_types[]=marketplace_webhook_provisioned&activity_types[]=marketplace_updated
```